**Designing a state machine: is "paused and awaiting my tool" a real state?**

*I'm drawing states for a Claude API agent that uses web search plus my own functions. I added a combined state for "server loop paused, client tool pending". Keep it?*

You can delete that state. A response with `stop_reason: "pause_turn"`, meaning the API paused its server-side tool loop during a long turn, never contains a client `tool_use` block for your code to answer. The reverse also holds: whenever Claude stops to call your tools, `stop_reason` is `"tool_use"`.

The two states do share one trait. Either can include a `server_tool_use` block whose server-run tool hasn't executed yet, so that block alone won't tell you which state you're in. Read `stop_reason` to separate them.